The Regulatory Source Catalog for the reg-feed-watcher skill, part of the regulatory-legal plugin in Anthropic's claude-for-legal repository, sets one rule for secondary sources, meaning commentators, aggregators and law firms that summarize what regulators publish: "Treat content from these sources as leads, not authority." When a secondary outlet reports that "the FTC issued X", the instruction is to find X on ftc.gov and only then rely on it. Items pulled from these feeds carry the tag `[secondary source]` in the digest.